**Q: After removing a plugin's last installation, how do I know whether Claude Code left its data behind?**

There are two indicators. With `claude plugin uninstall --json`, the result shows `keptData: true`. In a session, `/plugin` displays `· data preserved`, provided it asked you about the data.

They appear when data survives the final uninstall, for example because you passed `--keep-data`, because another installed plugin shares the folder, or because Claude Code couldn't read back the list of installed plugins.

Version matters for some of those cases. Unless you chose to keep the data yourself, `keptData: true` and `· data preserved` require Claude Code v2.1.281 or later.